Two choices are encoded whenever text goes to a Claude Managed Agents session from Go: what kind of event it is, and what kind of content the event carries. The Anthropic Go SDK's beta namespace expresses each choice as a union, a struct with a field per variant. For the event kind, each item in `Events` sets `OfUserMessage` on an `anthropic.BetaManagedAgentsEventParamsUnion`. For the content kind, each item in the message's `Content` sets `OfText` on an `anthropic.BetaManagedAgentsUserMessageEventParamsContentUnion`.

```go
content := []anthropic.BetaManagedAgentsUserMessageEventParamsContentUnion{{
    OfText: &anthropic.BetaManagedAgentsTextBlockParam{Text: "Summarize the repo README"},
}}
events := []anthropic.BetaManagedAgentsEventParamsUnion{{
    OfUserMessage: &anthropic.BetaManagedAgentsUserMessageEventParams{Content: content},
}}
```